Priya builds a travel-research assistant in Python. One Claude agent leads and spawns helper agents to check parts of an itinerary in parallel. The answers are thorough, but the team keeps digging while the customer waits, because nothing in any agent's context says how long the wait has been.

The Claude Cookbook notebook "Multi-agent teams under latency pressure and budgets" (published September 18, 2026) addresses this using only the Messages API. It starts one shared clock when the task starts and shows it to every agent before every turn, as a line such as `[elapsed 252s]`. One of two additions then changes the team's pace: a single sentence saying that time matters (latency pressure), or a budget on the clock line, `[elapsed 252s / 600s]`.

The notebook defaults to `claude-fable-5-1`. The approach has not been fully tested on Claude Opus 5 and earlier models.